How a session ends decides what last happens to its memories in the claude-quickstarts docker-memory demo. A session that finishes cleanly gets one closing reconcile between its local memory directory and the server's memory store. When a session dies partway through its run, that closing reconcile does not take place. Instead, the Python SDK handles the directory with a limited, upload-only step: a bounded push-only flush.